**`client.beta.organization.retrieve` (Anthropic Python SDK, beta)**

`client.beta.organization.retrieve()` returns a `BetaOrganization` object. It takes no arguments, so the caller passes neither an ID nor request parameters. The HTTP request behind it is GET /v1/organizations/me. The method lives directly on the `organization` resource in the SDK's `beta` namespace, the same resource that holds sub-resources such as `api_keys`, `invites` and `service_accounts`.

```python
# client is an Anthropic Python SDK client
org = client.beta.organization.retrieve()
# -> BetaOrganization
```